Product names are the output of a branding agency's brainstorming tool, and its developer had tuned two sampling settings to control how adventurous the suggestions were. His request builder always filled in both `temperature` and `top_p`. When he prepared to move the tool from Claude Opus 4 to Claude Opus 4.1, that builder needed a change.

Anthropic launched Claude Opus 4.1 on August 5, 2025 as an incremental update to Claude Opus 4, with enhanced capabilities and performance improvements. The launch came with one condition on sampling: a request to Claude Opus 4.1 could specify `temperature` or `top_p`, but not both. Either parameter was acceptable alone. The developer therefore had to pick one of the two for Claude Opus 4.1 requests and leave the other out. If he kept `temperature`, the builder had to stop sending `top_p`, and the same held in reverse.